**Does "stored" mean members can use it?**

*I assumed that once my check found the version in the Claude Platform Plugins API, recovery was finished. A member says the plugin's skills still aren't available.*

Storage and usability are separate. An upload can be stored while the server hasn't finished registering the version's skills with claude.ai, the step that makes them usable, and no field shows whether it completed. Follow the troubleshooting steps for the `registration_pending` error. First rule out the version's content scan and the plugin's installation settings. If the plugin is not pinned, upload the same files again; this stores another identical version, normally served at once, and members can lose the plugin. If it is pinned, upload a new version and set `served_version_id` to it.